**Q: Our team already has tools for writing new code. Does Claude Code cover anything beyond that, like planning or maintenance?**

Yes. Claude Code, Anthropic's coding agent, is designed to help at every stage of the software development lifecycle. Its range starts with exploring a codebase you have never seen and extends to shipping and maintaining production code. The lifecycle breaks down into five stages:

1. Discover
2. Design
3. Build
4. Deploy
5. Support and scale

Implementing code belongs to Build, which is only one of the five. Project planning falls under Design, CI/CD automation falls under Deploy, and debugging errors or running a large-scale refactor falls under Support and scale.